**The "task" key in the course's evaluation dataset**

In the Claude Academy course "Claude with Amazon Bedrock", `"task"` is the key that every object in the prompt evaluation dataset carries. The dataset, which holds the test inputs for the course's AWS code prompt, is a JSON array of these objects. The value of `"task"` describes a job to be solved:

```json
[
  {"task": "Create a Python function to extract the AWS account ID from an ARN"}
]
```

Each object is one test case that gets combined with the prompt and sent to Claude.